**Does Claude Code need NET_ADMIN and NET_RAW in a dev container?**

*The example dev container in anthropics/claude-code adds `NET_ADMIN` and `NET_RAW`. I take it Claude Code won't run without them?*

Claude Code runs without them. Those capabilities exist for the firewall. The reference dev container ships a script called `init-firewall.sh`, which restricts outbound traffic to the destinations the script permits. Operating a firewall inside a container takes extra permissions, so the reference configuration grants `NET_ADMIN` and `NET_RAW` through `runArgs`.

Neither the script nor the two capabilities is a requirement of Claude Code itself. If you already have your own network controls, you can omit `init-firewall.sh` along with both capabilities and depend on those controls instead.